**Where engineering time goes on Claude Managed Agents**

Claude Managed Agents is Anthropic's suite of composable APIs for building and deploying production-grade agents. It pairs an agent harness, meaning the loop and supporting machinery that let a model call tools and act on the results, with production infrastructure. Gagan Bhat and Isabella He, both Members of Technical Staff on Anthropic's Applied AI team, describe the product in their claude.com article "The evolution of agentic surfaces: building with Claude Managed Agents."

Their account starts from a pattern the Applied AI team says it sees repeatedly: infrastructure is what separates a prototype from a production agent, and teams often burn development cycles on security, state management, permissioning and harness tuning. A developer who turned Claude into an agent through the API had to build a loop that asked the model what to do, ran the tool, fed the result back and repeated. That scaffolding could need tuning as models evolved.

The Applied AI team reports a shift among teams that share what they are building on Managed Agents. Time that once went to production infrastructure now goes to the work that differentiates one agent from another, which the team identifies as two things: managing context and tailoring the experience to users.

Model releases are handled differently as well. According to Anthropic, a team on Managed Agents responds to a new model by updating its agent to use that model, rerunning its evals (the tests it uses to measure the agent's performance) and shipping the improvement. The architecture underneath is not touched.